**Q: We just added a new outside firm to our bench, and honestly our appetite for risk has shifted this year too. I run about thirty matters through the claude-for-legal litigation plugin. Should I go note this in each matter's file?**

Put it in the house practice profile instead. Every skill in the `litigation-legal` plugin reads `~/.claude/plugins/config/claude-for-legal/litigation-legal/CLAUDE.md` first, before doing its work. For that reason the plugin's README names both of your situations, a change in risk appetite and bringing on new outside counsel, as reasons to update that file. Its wording is "update it — don't paper over it in individual matters." Because all skills start from that profile, one edit there reaches every skill you run afterward.